An error saying that Remote Control isn't enabled for your account tells you Claude Code's availability check came back off. The usual cause is outdated cached entitlements after a plan change, which `claude auth logout` and then `claude auth login` refresh. To find out exactly which of the eligibility checks didn't pass, run `claude doctor`.